**Making sentences computable**

Devon writes software for a furniture retailer and has thousands of customer reviews. He wants his program to recognize that two reviews say similar things, but his code can only check whether strings share characters or words. He is looking for some form of the text that arithmetic can operate on.

That form is a text embedding, a numerical representation of the meaning contained in some text. It converts words and sentences into a format that computers can work with mathematically. Devon passes a review such as "I'm very happy today!" to an embedding model and gets back a long list of numbers, which can be compared with the list for another review. Embeddings are also the foundation of semantic search in RAG (retrieval-augmented generation) systems that select passages for Claude. Claude doesn't produce them itself, and the Claude Academy course on Vertex AI uses `text-embedding-005`.